A financial planner supporting a lead advisor needs to know which topics to raise with a couple nearing retirement and where their plan stands. The sample `/pre-meeting` document in Anthropic's Claude for Financial Advisors plugin handles both in its Planning Opportunities section.

For the fictional Millers, it lists topics to discuss, model or flag. Rebalancing is up for discussion because equities sit 5 points over target. A partial Roth conversion is worth modeling while Jordan's consulting income is down. A 529 funding comparison is ready for the grandchild question. Casey reaching age 59½ next year is marked "no action, just flag."

The section ends with a plan snapshot from the planning platform, last updated 2026-05-14. It shows net worth of $3.2M, an 81% probability of success and a retirement goal of $150,000 a year starting 2030.